**Finding out what an organization setting used to be**

Priya administers Claude for an engineering firm. She keeps a spreadsheet of organization settings and updates it by hand whenever a colleague mentions flipping a switch, so it is usually out of date.

The Compliance API activity feed already records these changes. A call to `GET /v1/compliance/activities` returns a paginated list of activities, and a `ClaudeOrganizationSettingsUpdated` activity carries an array named `updates`. Setting-change entries in that array, such as those for Claude Science, Artifacts and skill sharing, share one layout: `type` names the setting, `previous_value` holds the old value and `current_value` holds the new one.

```json
{
  "type": "artifact_publishing_enabled",
  "previous_value": false,
  "current_value": true
}
```

Both value fields are optional and nullable, so Priya's script has to handle a missing field or a null. It should also keep paging until `has_more` is `false`.